**bubblewrap and socat for the Claude Code HIPAA settings example**

bubblewrap and socat are two tools to install on Linux and WSL2 when deploying the HIPAA settings example from the anthropics/claude-code GitHub repository. The installation is step 8 in the example's list of edits to make before deployment. The example consists of sample `managed-settings.json` and `managed-mcp.json` files for Claude Code, written for organizations that have the HIPAA configuration applied.